A retailer shares a hosted support platform with many other companies. Its operations manager wants to verify which account identifier his administrator entered when setting up automatic sign-in from Claude, since the platform uses it to find the retailer's account.

The value appears as `partner_tenant_id` on the `mcp_server_managed_auth_updated` activity in the Compliance API (`GET /v1/compliance/activities`). It is the organization's tenant ID at the connected service behind the MCP server, after the change. An administrator sets it in the Tenant ID field of the server's enterprise managed authorization (auto-connect) setup.

With Claude-issued auth (`managed_auth_mode` "claude"), the ID is included in identity assertions so the connected service can route them to the organization's tenant. The field is null when none is set, which is always the case in other modes. The earlier value is in `previous_partner_tenant_id`.